**Q: What does Parcha actually do, and who uses it?**

Parcha helps banks and fintechs onboard customers efficiently with stronger compliance, using AI to scale customer due diligence, the checks an institution runs on the businesses and individuals it deals with. Anthropic's customer case study on Parcha names four customers among the world's largest fintech companies: Airwallex, Pipe, Flutterwave and Alloy. It says Parcha helps them navigate complex regulatory requirements while they keep growing rapidly. Miguel Rios Berrios, Parcha's CTO, puts it this way: "The world's leading fintechs and banks use Parcha to scale their customer due diligence processes with AI."